**Q: I manage a small team and I'm trying to explain Claude Cowork to them in a sentence or two. What's the one idea they need to grasp?**

Tell them Cowork is about delegating, not just chatting. In Claude Cowork, a mode of the Claude desktop app, you describe the outcome you want and hand over an entire piece of work. That includes gathering the context, doing the analysis, producing the files and using the tools along the way. Claude plans the job, executes it and delivers it completed. So a teammate might say, "Pull together this week's project updates into a summary document," and expect the document itself to come back.